An uppercase letter in a plugin's name draws a warning from Claude plugin directory validation, while an accented letter such as `é` blocks the submission as **Non-ASCII identifier**. Only non-ASCII characters block under this pattern check, and every other deviation warns. To avoid both results, keep to at most 64 characters drawn from lowercase letters, digits, and hyphens, with a letter or digit at each end. The value being checked is `name` in the manifest `.claude-plugin/plugin.json`.